# Comparison: Typed Text, File Contents and Shell Context in Claude Code Slash Commands

A Claude Code slash command is a prompt stored as a Markdown file, and parts of that prompt can be filled in at the moment of invocation. The command-development skill in Anthropic's plugin-dev plugin documents several mechanisms, which differ in where the material comes from.

| Mechanism | What it supplies | Example in the command file | Invocation |
|---|---|---|---|
| `$ARGUMENTS` | All arguments as one string | `Fix issue #$ARGUMENTS following our coding standards and best practices.` | `/fix-issue 123` |
| Positional plus remaining arguments | Separate values, then the rest | `Deploy $1 to $2 environment with options: $3` | `/deploy api staging --force --skip-tests` |
| `@` with an argument | The contents of a file | `Review @$1 for:` | `/review-file src/api/users.ts` |

The first two rows substitute text that the user typed. The issue prompt becomes "Fix issue #123 following our coding standards...". The deployment prompt becomes "Deploy api to staging environment with options: --force --skip-tests", where both flags at the end land in `$3`.

The third row uses the typed text as a path. Because `@` includes a file's contents, Claude reads `src/api/users.ts` before processing the command.

Inline bash execution is a further mechanism, and it gathers context dynamically. The bash commands run before Claude processes the slash command. The skill recommends it for dynamic context such as git status or environment variables, for gathering project or repository state, and for building context-aware workflows. It leaves the complete syntax and working examples to the bash execution part of `references/plugin-features-reference.md`.